**Finding out why a Claude apps gateway exited at startup**

When a gateway server for Claude Code quits during boot, read the final line it wrote to stderr, because that line identifies what went wrong. The marker that separates a failed boot from a completed one is the message `claude gateway listening on`: an exit before that message means startup stopped early. This applies to Claude apps gateway, Anthropic's self-hosted gateway that signs developers in through a corporate identity provider and is started with `claude gateway --config gateway.yaml`.